**Fill-in template: the written plan for an eval hill-climb**

Use this template before starting `/claude-api hillclimb`, the loop that improves a Claude-powered app by running a fixed eval, reading failures, changing the codebase and rerunning. No file is edited until the owner of the app has answered the plan with a clear yes. Draft the plan unprompted, since it is what allows the owner to leave the loop alone instead of looking in every twenty minutes.

*Scope.* Write two columns with these headings and fill them from what was agreed to be in scope. The rows below are an example for a recipe assistant.

| will change | won't touch |
|---|---|
| system prompt | eval cases |
| tool descriptions | grader |
| `effort` | search backend |

A reader should see at once which files and knobs are in play.

*Who applies changes.* State the agreed arrangement in one line.

*Approach.* Keep it to a short paragraph. A typical one settles four blanks:

1. The cycle of a round. A fresh analyzer reads the train traces (transcripts of the cases used for iterating) and proposes a single change. The change is applied, the full set is rerun, and a status table is posted.
2. The bar for spending a round. A change has to be large enough to register above the eval's noise floor. A new rule or a rewritten section qualifies, and a reworded line does not.
3. The first levers. Early rounds move different things, namely tool descriptions, the system prompt and `effort`, in order to locate the headroom.
4. The limit, for instance "Running 8 rounds max."

Send all three parts together and wait for the answer.